**`keep: "all"` is the condition for context editing on a thread**

`clear_thinking_20251015` works with message threads only when it is configured with `keep: "all"`. Message threads are a beta of the Claude Messages API (header `message-threads-2026-08-12`) in which the `thread` request field has the server hold a conversation, so that each later request sends just the new messages. Context editing as a whole is unsupported on a thread, and this single configuration is the exception. A different `keep` value falls outside the exception, and so does every other kind of context edit.